**Q: `/resume login-fix` in agent view says `isn't available in agent view`. Why?**

In Claude Code's agent view (the research-preview screen you open with `claude agents`), `/resume` only works bare. It fails with that message in four cases:

- you named an id or a search term after `/resume`
- the view is scoped with `--cwd`
- the view was started with `--safe-mode`
- the view was opened with a flag such as `--permission-mode` or `--settings`

Yours is the first case, so retype `/resume` alone and choose the session from the picker of past sessions. If the bare command still fails because you launched with one of those flags, start again from your shell without the flag, then type `/resume` by itself:

```bash
claude agents
```